During a code review, Mei spots that a colleague tagged custom metadata in their Model Context Protocol (MCP) server with `com.mcp.tools/region`. It seemed a tidy way to say "this belongs to our MCP tooling".

That prefix is off limits. Keys in MCP's `_meta` field, which carries additional metadata between clients and servers, can start with a prefix of dot-separated labels ending in a slash. Whenever the second label is `modelcontextprotocol` or `mcp`, the prefix is reserved for MCP use.

```text
io.modelcontextprotocol/        reserved
dev.mcp/                        reserved
org.modelcontextprotocol.api/   reserved
com.mcp.tools/                  reserved
com.example.mcp/                not reserved
```

Only the second position matters. In `com.example.mcp/` the second label is `example` and `mcp` comes third, so the reservation does not apply. Mei suggests renaming the key to `com.example.mcp/region`, which keeps the meaning her colleague wanted.